**`hooks` in Claude Code skill frontmatter**

The `hooks` field is an optional part of the YAML frontmatter at the top of a Claude Code skill's `SKILL.md` file. It holds hook definitions, written as a YAML map in which each key is an event name, such as `PreToolUse`. Claude Code places limits on skill hooks. The field is not among the six that the Agent Skills spec allows, so a claude.ai skill upload that includes it fails with an error.